**Legacy user-profiles beta headers and `external_user_details`**

`user-profiles-2026-03-24` and `user-profiles-2026-08-18` are legacy beta headers for user profiles, the Claude API's records of the entities that a platform serves. Under either header, a returned profile has no `external_user_details` object. Both serve the platform's own reference for the entity, otherwise `external_user_details.reference_id`, as a top-level `external_id`. Only `user-profiles-2026-08-18` also serves the account-opening time, otherwise `external_user_details.onboarded_at`, which it names `external_user_onboarded_at`.